Claude Haiku 5.5 is one of five models that Anthropic documents as migration targets, meaning models that an application can be moved to from a previous Claude version with the help of a guide. The other four are Claude Sonnet 5.6, Claude Opus 5.6, Claude Mythos 5.2 and Claude Fable 5.2. The Claude Platform migration guides describe this group as the latest Claude models.